**Our team just got set up on Claude Platform on AWS with Claude Fable 5.2 and Claude Opus 4.6. Can both summarize a conversation when our code asks?**

Both can. The feature is on-demand compaction, available in beta through the Messages API on Claude Platform on AWS; send the `compaction` parameter with the `compact-2026-09-04` beta. The platform lists Claude Fable 5, 5.1 and 5.2; Claude Opus 4.6, 4.7, 4.8, 5, 5.5 and 5.6; Claude Sonnet 4.6, 5, 5.5 and 5.6; and Claude Haiku 5.5.

Compared with the Claude API, the only gap is the Claude Mythos family. None of Claude Mythos 5, 5.1, 5.2 or Claude Mythos Preview appears on the Claude Platform on AWS list for this feature.